Before an eval written in Python can request completions from Claude, it needs the library installed, a client object, and a model name. Running `%pip install anthropic` provides the library, and three more lines supply the rest:

```python
from anthropic import Anthropic
client = Anthropic()
MODEL_NAME = "claude-opus-4-8"
```

Later calls pass the constant along, as in `client.messages.create(model=MODEL_NAME, max_tokens=5, messages=messages)`. This is the opening setup of "Building evals", published in the Claude Cookbook on March 3, 2024.